Marcus leads a small team whose Atlassian Forge app is due for release on Friday. He has two worries. He wants the app checked before it goes out, and one stubborn bug has survived several rounds of guesswork.

Both worries match items covered by Atlassian Forge Skills, a plugin in the Claude marketplace that bundles Forge-focused skills with Forge MCP configuration. For the first, the plugin covers pre-deploy review, meaning a review of the app ahead of deployment. For the second, it covers systematic debugging for Atlassian Forge.

These two workflows sit in the same plugin that handles scaffolding and deploying Forge apps, so Marcus needs only the one bundle for review, debugging and release. Its listing is at https://claude.com/marketplace/plugins/atlassian-forge-skills.